`OfAuto` selects the `auto` permission policy for the Claude Managed Agents agent toolset in the Anthropic Go SDK. Under this policy a tool call can pause for approval. The field takes a pointer to an empty `anthropic.BetaManagedAgentsAutoPolicyParam` and sits in the `PermissionPolicy` union of the toolset's `DefaultConfig`, set when calling `client.Beta.Agents.New`. Go SDK 1.72.0 or later is required for `auto`.

```go
DefaultConfig: anthropic.BetaManagedAgentsAgentToolsetDefaultConfigParams{
    PermissionPolicy: anthropic.BetaManagedAgentsAgentToolsetDefaultConfigParamsPermissionPolicyUnion{
        OfAuto: &anthropic.BetaManagedAgentsAutoPolicyParam{},
    },
},
```